**What happens to the screenshots a shopping agent returns**

In a meal-planning app, Claude Sonnet 5.5 on the Claude API fills a grocery site's cart from the week's recipes. Watching screenshots and page text go out with each request, the developer wonders which retention terms that material falls under.

The feature in use is the browser use tool, declared as `browser_toolset_20260801` in a Messages API request. It is eligible for zero data retention (ZDR), with one qualification: restrictions apply to Covered Models, so the developer should check whether the chosen model is one before counting on ZDR.

Eligibility does not by itself create an arrangement. The screenshots, page text and tab state that the app returns are API request content. They follow the standard retention policy, or the ZDR arrangement if the developer has one. The browser session itself stays in the app's environment.